A data analyst writing her first Claude Code plugin needs to save an on/off switch, a number, a short list and a paragraph of free text for each project. She would like them in one file rather than several.

The plugin-settings skill in Anthropic's plugin-dev toolkit describes a `.claude/plugin-name.local.md` file with two parts. The first is YAML frontmatter, a block between `---` markers that holds structured configuration. The second is a markdown body for prompts or additional context. The skill's basic template shows boolean, string, numeric and list fields:

```markdown
---
enabled: true
setting1: value1
setting2: value2
numeric_setting: 42
list_setting: ["item1", "item2"]
---

# Additional Context
```

Her switch maps to `enabled: true`, her number to a field like `numeric_setting: 42`, and her list to one like `list_setting: ["item1", "item2"]`. The paragraph goes below the closing `---`.